**Two agents on different computer use versions, one migration target**

A team might run one Claude API agent on `computer_20250124` and another on `computer_20251124`, both versions of the computer use tool. Once they move to a model that supports the computer use toolset, the two share a destination. The work is larger than a find-and-replace on the type string: after the substitution, the remaining changes in the migration from `computer_20251124` must also be made. The type that both agents end up sending is `computer_toolset_20260801`.